**Q: We're building a little tool so our support team can keep Zoom Virtual Agent's knowledge articles up to date. It'll read, write, edit and delete them. What scopes are we looking at?**

Zoom Virtual Agent (ZVA) article endpoints belong to its Knowledge Management group. The granular OAuth scopes reference in the partner-built Zoom plugin's oauth skill (`anthropics/knowledge-work-plugins`) lists five of them:

- Get articles: `zva:read:list_km_articles`
- Get article: `zva:read:km_article`
- Create article: `zva:write:km_article`
- Update article: `zva:update:km_article`
- Delete article: `zva:delete:km_article`

Each is also listed with an `:admin` suffix, for example `zva:write:km_article:admin`. Fetching several articles and fetching one are separate scopes: the plural endpoint uses `list_km_articles` and the singular one uses `km_article`.